**The single-memory path in the beta Memories API**

`/v1/memory_stores/{memory_store_id}/memories/{memory_id}` is the address of one memory in the beta Memories API for Claude Managed Agents memory stores. It takes two identifiers, one for the store and one for the memory. Three methods act on it: `GET` retrieves the memory, `POST` updates it and `DELETE` deletes it.

```
GET    /v1/memory_stores/{memory_store_id}/memories/{memory_id}
POST   /v1/memory_stores/{memory_store_id}/memories/{memory_id}
DELETE /v1/memory_stores/{memory_store_id}/memories/{memory_id}
```